# `read-only in PowerShell in any letter case`

A Claude Code message that contains `read-only in PowerShell in any letter case` is about a variable name in a PowerShell command. It reports that the variable is read-only in PowerShell no matter how its letters are capitalized. The recovery step is to ask Claude to rename the variable, so that the command uses a different name.